**I've always pulled Claude's reply from the first content block. Is that safe for Message Batches results in Python too?**

No. In a succeeded result from the Message Batches API, the message's content list can begin with a thinking block, so the block at the front isn't guaranteed to hold the answer text. Pick the block by its `type` instead of by position. With the Anthropic Python SDK, this finds the first block whose type is `"text"`:

```python
for result in client.beta.messages.batches.results(batch_id):
    if result.result.type == "succeeded":
        text = next(b.text for b in result.result.message.content if b.type == "text")
        print(result.custom_id, text[:200])
```

The line works whether the text block comes first or follows a thinking block.